TRY, Norway's leading advertising and marketing group, faced two pressures before it adopted Claude Enterprise, according to Anthropic's case study. Clients increasingly demanded faster turnaround and more comprehensive deliverables, while proposal writing, research and routine tasks were consuming the time of TRY's creative talent. Because the group has an entrepreneurial culture, it needed a solution that would enhance creative autonomy rather than constrain it.